The Truffle Hound is Trap #1 among the ideation pitfalls in the scientific-problem-selection skill of Anthropic's Bio-Research plugin. It warns scientists not to become so good at one system or technique that they fail to ask questions of biological import. The skill labels "What is the role of p190 RhoGAP in wing development?" as a bad question and offers a better one: "How do signaling pathways and cytoskeleton coordinate to control wing development?" The self-check asks whether a question is driven by biological curiosity or by what the user is technically capable of.